**No ready-made sandbox worker on Claude Models on Google Cloud (Anthropic managed)**

Plan on writing worker code if your team intends to host its own sandbox for Claude Managed Agents on Claude Models on Google Cloud (Anthropic managed), where self-hosted sandboxes are in beta. Neither the `ant` CLI's worker nor the ones in the Go, Python, and TypeScript SDKs are supported there. The replacement needs the appropriate IAM roles and permissions for environments, and it makes direct calls to the Environments Work endpoints.